**True or false: five statements about Claude Tag read-only mode**

These statements concern read-only mode, an organization setting documented with the beta Claude Tag API for Claude Enterprise organizations. A "pipeline" here is the scripts or Terraform configuration that call that API.

**1. Turning on "API / Terraform read-only mode" makes Terraform runs fail on writes.**
False. That is the setting's label in claude.ai, and it misleads. The mode restricts people. Every Claude Tag API endpoint returns the same response in either state of the mode.

**2. The purpose of the mode is to help Claude keep behaving as the pipeline configured it.**
True. It does so by refusing most manual Claude Tag changes in claude.ai and Slack.

**3. With the mode on, nobody can change anything about Claude Tag by hand.**
False. The Claude Tag read-only mode rules define exceptions. Editing the contents of a Claude Tag Bundle, which gives Claude access to things such as repositories, is one of them.

**4. An organization owner can still make a restricted change in claude.ai while the mode is on.**
False. The refusal covers any person, owners among them. What an owner can do is turn the mode off.

**5. Once an owner has turned the mode off for one change, other restricted changes are still refused.**
False. A mode that is off refuses no manual change of any kind. That remains so until an owner turns it on again, whatever the reason for turning it off was.